The fixed asset register, the inventory valuation report, the prepaid amortization schedule, accrual detail schedules and the AR and AP subledger agings each hold the detail for a general ledger (GL) control account. They correspond, in order, to fixed assets, inventory, prepaid expenses, accrued liabilities, accounts receivable and accounts payable. Setting the control account's balance beside that detailed balance is what the `reconciliation` skill of Anthropic's finance plugin, in the anthropics/knowledge-work-plugins repository, calls GL to subledger reconciliation, and these six are the accounts it lists as common.